**Which labels a remote Microsoft 365 entry follows**

The labels that a remote Microsoft 365 connector entry follows come from a Claude Enterprise organization: where such an organization has connected the tenant, the remote entry honors the sensitivity labels blocked there. Adding Microsoft Purview label GUIDs to a local connector entry in Claude Desktop has no effect on the remote connector, because the local list, `sensitivityLabels`, covers only the entry that holds it.